A developer has been asked to assemble test cases for judging Claude's work on her team's codebase, and she wants help turning the team's pull request history into them. Anthropic's article "The path to an AI-native SDLC", published December 17, 2026, points to `/eval-builder`, which can help a team build an eval set from its own PRs. An eval set is a group of test cases that define correct results for that team. As of the article's publication, `/eval-builder` was in beta. The approach matches how the authors say Anthropic built its reviewer's eval set, from past PRs that caused incidents along with their reverts and fix-forwards. The article also advises using a small sample as the first eval set and keeping the step short.